**If I send just one new permission rule to the RBAC group default managed settings endpoint, does it get merged with what's already stored?**

It does not merge. `POST /v1/organizations/claude_code/managed_settings/rbac_group_default` takes a body parameter named `settings`, and that value is the whole settings document: a JSON object of Claude Code managed settings that replaces any document already stored. Sending this body makes it the entire default document:

```json
{
  "settings": {
    "permissions": {
      "deny": ["Read(./.env)"]
    }
  }
}
```

Include everything you want to keep in each request, together with the new rule. The endpoint is part of the beta Claude Code Managed Settings API, available only to Claude Enterprise organizations.